An advisor with a client call in an hour wants to know how far a retired couple's holdings have moved from their targets. She is not ready to think about trades and does not want proposed ones cluttering the document.

The drift-analysis template in Anthropic's Claude for Financial Advisors plugin, at `skills/portfolio-rebalance-review/templates/drift-analysis.md`, covers two kinds of run. Its Scope line reads either "analysis only, per advisor request" or names a full rebalance prep, where a draft rebalance plan, model mapping and rationale memo follow.

Two sections depend on that choice: "Draft Rebalance Plan" and "Before / After". Both are written only on a full rebalance prep. An analysis-only pass omits them both, so if she asks for analysis only, her document has no plan table and no after-plan allocation table.